**Questions and answers about everyday work in Claude Science**

*What is Claude Science meant to take off a scientist's desk?*
Anthropic's Claude Science product guide names three chores: assembling pipelines, wrangling databases and iterating on figures. It says the product was built for a scientist's most analysis-heavy work and repetitive workstreams, so that the scientist's hours go to design decisions and results interpretation.

*Does it help before any analysis begins?*
Yes. The guide calls the early stage "Discover and plan" and describes it as a cycle of reading, reconciling and designing that spans literature, public databases and the lab's prior results. It says Claude Science compresses that cycle. One use case is literature review and synthesis across primary sources.

*Who checks the citations in such a review?*
The guide assigns citation verification to the background reviewer.

*Where can parameter sweeps run?*
Claude Science can dispatch parameter sweeps, as well as machine learning (ML) modeling, to SLURM (a cluster job scheduler) or to a remote GPU.

*Which formats render while a manuscript is being written?*
Manuscript drafting and editing in Claude Science come with live rendering of LaTeX and of Markdown.

*What is a status update built from?*
Claude Science synthesizes progress reports and briefings for the PI (principal investigator) from two inputs, which are session history and lab notes.